**What `content` may hold when `clear_at` is `"next_user_message"`**

`clear_at: "next_user_message"` marks a Claude Messages API system message as turn-scoped, meaning it renders for one turn (beta header `mid-conversation-system-clear-at-2026-08-21`). Its `content` must be a string or one or more `text` blocks. Adding `tool_addition` or `tool_removal` blocks returns a 400 error, and so does setting `output_config`:

```text
messages.3: a turn-scoped system message supports text blocks only (clear_at: 'next_user_message')
messages.3: output_config is not permitted on a turn-scoped system message (clear_at: 'next_user_message')
```

Tool changes and `output_config` belong in their own `role: "system"` message that has no `clear_at` field.